Mei-Ling set up a pilot for the marketing department, which has its own Claude Team organization. A week later she hears that an analyst in another department, who has a Max plan and isn't in that organization, linked his work mailbox to Claude as well.

That follows from how the Microsoft 365 connector is approved. The Global Administrator's approval applies to the whole Microsoft tenant, the company's organization in Microsoft Entra, and not only to the Claude organization that asked for it. After approval, anyone in the tenant who has the connector in Claude can connect a work account, on any Claude plan.

Membership of the marketing team's Claude organization therefore doesn't decide who can connect. To keep the pilot to chosen people, the administrators have to take the separate step of limiting who can connect.